**Installing or indexing an MCP server without its tool list**

An IDE that installs and configures a Model Context Protocol (MCP) server needs discovery information: the server's existence, its endpoint, its transports and its protocol versions. A registry indexing the server needs the same information, and neither has to see the tools beforehand. This observation led SEP-2127 (created 2026-01-21, now a Final historical record) to release MCP Server Cards, its pre-connection metadata format, without letting the debate over primitives (tools, resources, prompts) delay adoption.